**`gcloud auth application-default print-access-token` with Update Deployment**

`gcloud auth application-default print-access-token` prints a Google access token from application default credentials. That token authenticates a request to the beta Managed Agents Update Deployment endpoint (`POST /v1/deployments/{deployment_id}`) on Google Cloud (Anthropic managed). The curl example runs the command through shell substitution and places the output in the `Authorization` header as a bearer token:

```bash
-H "Authorization: Bearer $(gcloud auth application-default print-access-token)"
```